**How the opening call and the follow-up call differ**

Starting a pausable turn and continuing it look nearly identical in the Python SDK. Both calls use `client.beta.messages.stream(...)` and pass `betas=["resumption-2026-10-08"]`. The opening call turns the feature on without a token, and the follow-up supplies the token that the paused response returned. That difference lives in the `resumption` parameter of Resumable Messages, a Claude API beta. Below, `resumption` is the paused response's `stop_details.resumption`, and `messages` already includes its complete blocks.

```python
# Opening call: resumption={"type": "enabled"}
# Follow-up call:
with client.beta.messages.stream(
    model="claude-opus-5-6",
    max_tokens=32768,
    messages=messages,
    resumption={"type": "enabled", "token": resumption.token},
    betas=["resumption-2026-10-08"],
) as stream:
    resumed = stream.get_final_message()
```